**Q: I'm new to this and want to try Anthropic's Excel Demo for the Claude Agent SDK. What do I have to install first? Someone told me LibreOffice is mandatory.**

LibreOffice is optional. The Excel Demo uses it for formula recalculation, but it is not a hard requirement. The prerequisites for this Electron desktop demo are:

- Node.js 18+ or Bun; either one works.
- An Anthropic API key, which you can get at console.anthropic.com.
- Python 3.9+, needed for the Python agent examples.
- LibreOffice, if you want it for formula recalculation.

Set these up on a development machine, since Anthropic intends the demo for local development only and says it should not go to production or be used at scale.